**We built an MCP server. How do we get it into Claude's connector catalog?**

*My company has a working MCP server and we'd love for Claude users to find it when they browse connectors. Is there a process, or is it invite-only?*

Organizations can submit their MCP servers for review and inclusion in the Claude Connectors Directory, the catalog used by claude.ai, Claude Desktop, Claude Mobile, Claude Code, and Cowork. The process has three steps:

1. Review the submission guidelines.
2. Ensure your server meets the security and compatibility standards.
3. Submit through the developer portal at claude.ai/directory/manage.

Anyone on a paid Claude plan can submit, but on Team and Enterprise plans an Owner submits, and role and organization requirements apply. All directory connectors are subject to the Anthropic Software Directory Policy and the Anthropic Software Directory Terms.